Ahead of a meeting with the finance team, counsel at a manufacturer expects two questions about a warranty lawsuit: what happened lately, and whether the amount at stake has moved.

Two sections of the `matter-briefing` template, in the litigation-legal plugin of Anthropic's claude-for-legal repository, address them. "What's changed recently" lists the last 3-5 entries from `history.md`, the matter's event log, most recent first. If the history is thin, the briefing says so.

"Exposure" gives the range and any change since intake. If the matter is reserved, the section also gives the current reserve and says whether recalibration is overdue.

She runs `/matter-briefing` with the lawsuit's slug, the short name it is logged under, and takes those two sections to the meeting. The plugin treats the briefing as a draft for attorney review, so she verifies the figures first.